# Code review: a restrictive configuration for Claude Desktop on 3P

A pull request proposes these managed-configuration values for Claude Desktop on 3P. Its description says that the change "removes all user plugins and extensions and lets laptops sleep."

```json
{
  "userPluginUploadsEnabled": false,
  "developerModeEnabled": false,
  "keepAwakeEnabled": false
}
```

**On `userPluginUploadsEnabled`.** This boolean ("Allow user-added plugins", since version 1.37937.0) closes the door to new plugins: the app hides every option for adding one and refuses uploads. The description overstates the result, though. Plugins that are already installed stay, and plugins placed on disk outside the app are neither removed nor blocked.

**A gap in the same line.** The key has effect only while the app runs in third-party mode, and a user who chooses Claude.ai at sign-in can leave that mode. The `deploymentMode` key is what prevents this, and the change does not include it.

**On `developerModeEnabled`.** With this boolean ("Allow Developer Mode", since 2.37337.1) off, the app's developer tools are unavailable, as is the option to install an unpacked extension. Three cases fall outside it. Unpacked extensions that are already installed keep working. An extension folder that someone copies into the app's extensions folder is not blocked. Packaged extensions, the `.mcpb` files, are governed by `isDesktopExtensionEnabled`, so that key needs its own decision.

**On `keepAwakeEnabled`.** This line matches the description. With the boolean ("Allow keep awake", since 2.7032.0) off, Claude never prevents sleep and hides its keep-awake switches.

**Requested changes.** Reword the description to say that the app's options for adding plugins and unpacked extensions are removed while existing ones remain, and address `deploymentMode` and `isDesktopExtensionEnabled`.